**We never enabled the Compliance API, so I take it there are no audit logs for our Claude organization?**

There are. In an Enterprise Admin Console deployment of Claude Desktop, Anthropic stores your Claude organization's audit logs whether the **Compliance API** switch is on or off. They cover events such as Claude sign-ins and sign-outs, invitations, role changes, and group changes, and you can export them.

An event can include details such as the names and email addresses of the people involved, along with the IP address, device ID, and user agent of the person who acted. The record that does depend on the switch is the Compliance API's Activity Feed.